**Inherited code with BetaMCPToolsetParam: what does each field control?**

*A teammate left and I now own a Go service calling Claude. One struct has `MCPServerName`, `DefaultConfig` and `Configs`, with zero comments. Can someone decode it?*

That struct is the toolset half of the beta MCP connector in the Anthropic Go SDK. It goes into `Tools` through the `OfMCPToolset` variant of `anthropic.BetaToolUnionParam`.

- `MCPServerName` picks the server, matching a `Name` in `MCPServers`.
- `DefaultConfig`, of type `anthropic.BetaMCPToolDefaultConfigParam`, holds the default tool setting.
- `Configs`, of type `map[string]anthropic.BetaMCPToolConfigParam`, holds per-tool settings keyed by tool name.

```go
{OfMCPToolset: &anthropic.BetaMCPToolsetParam{
    MCPServerName: "my-server",
    DefaultConfig: anthropic.BetaMCPToolDefaultConfigParam{Enabled: anthropic.Bool(false)},
    Configs:       map[string]anthropic.BetaMCPToolConfigParam{"search_tickets": {Enabled: anthropic.Bool(true)}},
}},
```

Read aloud, this says: on `my-server`, tools are disabled by default and `search_tickets` is enabled. The request goes through `client.Beta.Messages.New`.